Volunteers at a food-bank network paste the same guidance into Slack every time they ask Claude about deliveries: keep it short, name the warehouse. The network's developer wants that guidance stored once for the channel and kept in the repository.

The `anthropic_beta_claude_tag_slack_channel` resource in Anthropic's Terraform provider sets a channel up in Claude Tag and manages its settings. Slack's own IDs go in `slack`, and the configuration goes in `settings`:

```hcl
resource "anthropic_beta_claude_tag_slack_channel" "deliveries" {
  slack = {
    workspace_id = "T01ABCD2EFG"
    channel_id   = "C0123456789"
  }

  settings = {
    enabled = true

    instructions = <<-EOT
      Keep answers short and name the warehouse first.
    EOT
  }
}
```

Running `terraform apply` turns Claude on in the channel and stores the instructions. If the channel is already set up, that first apply permanently clears stored settings the block omits, so look it up with the Claude Tag API beforehand. The API is in beta and limited to Claude Enterprise organizations.